**I set up an integer column to store compliance group IDs from the Claude API. Will that work?**

It won't, because the ID is text. In the response from Get Compliance Group (`GET /v1/compliance/groups/{group_id}`), the `id` field is a string that holds the group's identifier as a tagged ID, meaning an identifier that starts with a prefix naming its type. An example value looks like this:

```json
"id": "rbac_group_012rppKaSVsmTo6NqRDXQXNF"
```

Change the column to a string type and keep the whole value, including the `rbac_group_` prefix. The endpoint's `group_id` path parameter takes a tagged ID of the same kind, such as `rbac_group_abc123`.